Hana runs a small design studio's internal server, where an administrator can switch on new tools at runtime. She needs to know exactly what JSON to send so that subscribed clients learn about the change.

In the Model Context Protocol (MCP) 2026-07-28 schema, that message is `ToolListChangedNotification`. It has `jsonrpc` set to `"2.0"`, `method` set to `"notifications/tools/list_changed"`, and an optional `params` of type `NotificationParams`. As a notification, it expects no response. The example message carries the subscription ID inside `_meta`, under the key `io.modelcontextprotocol/subscriptionId`:

```json
{
  "jsonrpc": "2.0",
  "method": "notifications/tools/list_changed",
  "params": {
    "_meta": {
      "io.modelcontextprotocol/subscriptionId": "listen-1"
    }
  }
}
```

Hana sends it only on a `subscriptions/listen` stream whose client requested `toolsListChanged`, and only after she has acknowledged that subscription.